A cautious engineer adds a guard to the Anthropic SDK for Ruby that inspects a server reply's shape before using it, arguing that the error will be clearer. `REVIEW.md` in anthropics/anthropic-sdk-ruby has reviewers report this as Important when the code could go on without it. The rule covers a new runtime check of an API response, including a model's tool input, and a new runtime type check of input the caller's types cover, even in a language that doesn't enforce types. A clearer error for a value that would fail anyway is no justification, nor is being more idiomatic or robust.

Four cases fall outside the rule: a null check on an optional value; a value deciding a security or permission question; a tool runner parsing a model's tool input into the tool's declared type; and reading into an error body that may not be an object where that read would otherwise throw, with its fields still passing through as-is.